**What a poll of the work queue returns**

A unit of work in a self-hosted environment on the Claude API is modeled as a work resource, and that resource is what comes back from long polling the environment's queue. The request is the beta Poll for Work call at `GET /v1/environments/{environment_id}/work/poll`, which the pre-built environment worker in the SDKs and CLI makes without the developer invoking it. The return type of that call is named `BetaSelfHostedWork`.